Greeting Claude with "Hello, Claude" under the system prompt "You are a scientist" amounts to an estimated 14 input tokens on `claude-opus-5-6`. System prompt and user message are reported together as one number in the `input_tokens` field. A Python program gets that number from Anthropic's SDK by creating a client and calling `client.messages.count_tokens`, which also accepts `tools`.

```python
import anthropic

client = anthropic.Anthropic()
messages = [{"role": "user", "content": "Hello, Claude"}]

count = client.messages.count_tokens(
    model="claude-opus-5-6",
    system="You are a scientist",
    messages=messages,
)
print(count.json())  # { "input_tokens": 14 }
```